**Q: Need to play PCM audio into a Zoom Video SDK session on Linux. How?**

Implement `IZoomVideoSDKVirtualAudioMic`, a virtual microphone. Keep the `IZoomVideoSDKAudioSender*` that the SDK hands to `onMicInitialize`, send your PCM audio from `onMicStartSend`, and assign the mic to `session_context.virtualAudioMic` before joining the session. The example in the Zoom plugin's Video SDK for Linux guide looks like this:

```cpp
class MyMic : public IZoomVideoSDKVirtualAudioMic {
    IZoomVideoSDKAudioSender* sender_;

    void onMicInitialize(IZoomVideoSDKAudioSender* sender) override {
        sender_ = sender;
    }

    void onMicStartSend() override {
        char* audioData = LoadPCMAudio();
        sender_->Send(audioData, length, 32000);
    }
};

session_context.virtualAudioMic = new MyMic();
```

The third argument to `Send` is the sample rate, and this example passes 32000.